**How to use the Claude Code 2.1.69 additions for skills, plugins and hooks**

These steps are for developers who extend Claude Code with skills (described in a SKILL.md file), plugins and hooks (handlers that run on events). Each feature arrived in version 2.1.69.

1. **Refer to a skill's own folder.** Write `${CLAUDE_SKILL_DIR}` in SKILL.md content when the skill needs to reference its own directory.

2. **Point to a plugin inside a larger repository.** Use the plugin source type `git-subdir`, which targets a subdirectory within a git repo.

3. **Activate plugin changes.** Run `/reload-plugins` to apply pending plugin changes without restarting.

4. **React to instruction loading.** Attach a hook to the `InstructionsLoaded` event. It fires when CLAUDE.md or `.claude/rules/*.md` files are loaded into context.

5. **Identify the agent.** Read `agent_id` in hook events for subagents, and `agent_type` for subagents and for `--agent`.

6. **Show worktree details.** In a `--worktree` session, status line hook commands receive a `worktree` field with the name, path, branch and original repo directory.

7. **Build on the API.** Use the `/claude-api` skill when building applications with the Claude API and Anthropic SDK.

Organization controls from the same release can affect plugin installation. `pluginTrustMessage` in managed settings adds organization-specific context to the trust warning shown before a plugin is installed, and `pathPattern` in `strictKnownMarketplaces` regex-matches file/directory marketplace sources alongside `hostPattern` restrictions. Version 2.1.69 also started fetching policy limits, remote control restrictions among them, for Team plan OAuth users and not just for Enterprise.